Ten minutes ago, Rafael added his monitoring server's domain to the list of hosts that his Anthropic-hosted cloud environment may reach. He has been refreshing his dashboard since then, with a Claude Code cloud session still open from the morning, and nothing has come in.

Waiting won't help. Claude Code's OpenTelemetry export doesn't pick up network allowlist changes in a cloud session that is already running. After changing the allowlist, Rafael needs to start a new session.

His teammates also work with Claude in a Claude Tag channel, whose sessions run in a cloud environment too. There, the equivalent step is to send this message in the channel:

```text
@Claude !restart
```

If his setup exports metrics, he can check the backend for `claude_code.session.count`, which Claude Code emits when a session starts. For a logs-only setup, he submits a prompt and looks for the `claude_code.user_prompt` event.